**Our inspector flagged a part, but nobody can find the spec it supposedly violates. What does the inspection-to-capa skill in Claude for Manufacturing do with that?**

It stops. The `inspection-to-capa` skill, part of Anthropic's Claude for Manufacturing plugin in the anthropics/claude-plugins-official repository, writes the nonconformance report (NCR) at step 2 against a cited requirement. If that requirement cannot be located, the skill tells Claude to block the chain at step 2 and never to invent one. The skill regards the block as "a complete and honest outcome," so a blocked run has not failed. Finding the citation later does not by itself release the chain. Gate 1 still follows step 2, and there a quality owner confirms the finding, the cited requirement, the suspect scope and the containment plan.